# Handover note: files in our Ruby research assistant

Priya, you are taking over the part of the service that exchanges files with Claude. It uses the Claude Files API through the Anthropic Ruby SDK. Keep the SDK at 1.64.0 or newer: the Files API is out of beta, and that is the first version where `client.files` works with no beta header. In the snippets, `client` is our SDK client.

**Files going to Claude.** After `client.files.upload` returns an object, which we name `file`, the summary request for a PDF looks like this:

```ruby
client.messages.create(
  model: :"claude-opus-5-6",
  max_tokens: 16000,
  messages: [{
    role: "user",
    content: [
      { type: "document", source: { type: "file", file_id: file.id } },
      { type: "text", text: "Summarize this document." }
    ]
  }]
)
```

Two keys called `type` appear in the first content block, and they mean different things. The inner one, in `source`, is `"file"` whenever the block points to a Files API upload. The outer one describes the material: `"document"` for something like a PDF, `"image"` for an image. When users start attaching pictures, the block becomes:

```ruby
{ type: "image", source: { type: "file", file_id: file.id } }
```

**Files coming from Claude.** For a file that Claude generated, `client.files.download(file_id).read` gives us the contents, and we write them out with `File.binwrite`:

```ruby
path = "output/result-001.bin"
File.binwrite(path, client.files.download(file_id).read)
```

Notice that our own code sets `path`. Please keep it that way, and do not substitute the generated file's own name for it.